**Q: As a non-lawyer, when will the corporate-legal plugin stop and check with me before going further?**

It pauses before steps that have legal consequences. For users who identify as non-lawyers during setup, the cold-start-interview skill in Anthropic's corporate-legal plugin has Claude name these steps: signing a contract, terminating someone, sending a demand, filing something, clearing a launch and responding to a regulator. At those points, Claude says, it will ask whether you have reviewed the matter with an attorney. It will also put together a short brief so that the conversation with the attorney goes quickly.